INC-2009.md is a file in the test-fixtures/corpus/threads/ directory of Anthropic's oncall-kit repository on GitHub. It contains a short incident thread between Jordan Lee and Dan Kovac dated 2026-06-17, and its heading marks it "FICTIONAL — test fixture". The participants, the timestamps and the CI problem they discuss are all invented, so the file is not a record of a real outage. The oncall-kit itself is a reference implementation for putting Claude in a team's incident channel.